**Learning Claude for everyday work**

A newcomer who wants to go from a first conversation with Claude to using it in daily work needs to learn effective prompting, and after that projects, artifacts, skills, and connected tools. One Claude Academy resource spans that whole range, from the opening chat through to connected tools. Its name is Claude 101, and it is listed first under "Start here" on the Claude product page.